**I'm building a Claude Code plugin that needs a token from each user. Can the plugin ask for it during setup, and where does the value end up?**

Plugin options handle this. Claude Code 2.1.83 (March 25, 2026) made them available externally under `manifest.userConfig`, which allowed plugins to prompt for configuration at enable time, that is, when the user enables the plugin.

Mark the token with `sensitive: true`. In that release, storage of sensitive values depended on the platform: macOS kept them in the keychain, and other platforms kept them in a protected credentials file.